When a past conversation doesn't turn up after a user asks Claude to find it, the search boundaries may be the reason. A search of project conversations stays inside that one project, while the other searchable set is every chat held outside of projects. Chats where Claude drew on accounts the user linked in Personal Finance are left out by design. These limits belong to chat search, the Claude feature for referencing previous conversations on Pro, Max, Ultra, Team, and Enterprise plans.